**Test plan: response handling and stored chats on Claude Sonnet 5.6**

These cases check Messages API code after a move to Claude Sonnet 5.6. Unless a case says otherwise, it applies to every starting model.

**Case A: a route that never used thinking.** Thinking can't be turned off on Sonnet 5.6. Pass if the route now uses adaptive thinking with `output_config.effort` at `low` and has a higher `max_tokens` output limit than before.

**Case B: thinking blocks in the response.** Pass if the parser handles thinking blocks alongside the rest of the content.

**Case C: visible reasoning.** Run this case if the interface shows thinking text or the text between tool calls. Pass if the request sets the thinking display.

**Case D: schema failure.** Run this case if the code uses structured outputs or strict tools. Give the handler output that doesn't match the schema, and pass if the application deals with it.

**Case E: schema contents.** Inspect the same schemas. Pass if no nonstandard keywords remain.

**Case F: a model change partway through a chat.** Start a conversation on the old model and continue it on Sonnet 5.6. Pass if the request includes the full history.

**Case G: a saved conversation.** This case is for code migrating from Claude Sonnet 5, 4.6, 4.5 or 4, or from Claude Haiku 4.5. Load a stored conversation and replay it. Pass if the replay goes through the account that originally produced the conversation. This step isn't listed for migrations from Claude Sonnet 5.5 or Claude Haiku 5.5.